**Q:** When an error arrives in the middle of a stream in the Anthropic Rust SDK, what do I get, and how do I classify it?

**A:** An error event in a stream is an `ErrorEvent`. It has no `status()`, so the method to classify it with is `kind()`, which follows the event's code or type. The CLAUDE.md of anthropic-sdk-rust notes that this is the repository's own rule: it takes the place of the shared rule that such an event never gets the class for a status.